Two sister companies, a ferry operator and a bus line, compare notes. Both applied to Anthropic from links sent by the vendor of their Claude-based timetable assistant, and both report being told they aren't eligible yet. The ferry operator saw it right after submitting, the bus line weeks later.

These are different outcomes for an Enterprise Frontier Safeguards (beta) application in Anthropic's Verification Portal. A submitted application shows **In review**. The ferry operator got a message in its place, which means the portal didn't send the application, so there is no decision to wait for.

The bus line's page shows the decision status **Not eligible yet**. That means Anthropic didn't approve the application, or an approval ended. From that status, the company clicks **Apply again** once any reapplication time on the page arrives, or **Contact support** if none is given.